Keeping an auditable raw snapshot while planning a Google Sheets import, and while reconciling a new export against a prior one, is the purpose listed for one skill in the Claude marketplace. It comes from Automations.app as part of the Google Sheets Skills - Automations.app plugin, and its name is `google-sheets-csv-import-and-reconciliation`.